**Q: I designed an MCP feature that works beautifully when the client, server and model are all top-tier. It does nothing useful otherwise. Is that a problem for a proposal?**

It is, since the design runs against "interoperability over optimization," one of the Model Context Protocol (MCP) design principles. MCP runs across clients, servers and models of widely varying sophistication, so it favors features that degrade gracefully over features that only work when every participant is equally capable.

Your design falls in the second category. Consider how it could behave when one participant is less capable than the others. If you submit it unchanged as a Specification Enhancement Proposal (SEP), the proposal should say that it cuts against this principle and argue why.